**The `anthropic.messages.create` span**

`anthropic.messages.create` is an OpenTelemetry span with two sources. The Anthropic SDK emits it with kind `CLIENT` for each Messages request, streamed or not. The Claude API emits it with kind `SERVER` for each `POST /v1/messages` request that it authenticates. A request produces one such span from the API, and that stays true even when a fallback model serves the request.